Step-by-step derivations for an engineering consultancy's calculation reports run very long. The in-house tool asks Claude for one piece at a time through live calls and glues the pieces together. The developer wants one uninterrupted response and wonders whether a live call can deliver it.

Extended output, in beta, allows up to 300,000 output tokens in one response, but it works only on the Message Batches API, the asynchronous route for Messages requests. It is intended for long single-turn responses: long reasoning chains like these, and also book-length drafts, technical documentation, exhaustive data extraction and large code scaffolds.

The developer moves the job into a batch, sends the `output-300k-2026-03-24` beta header, and picks a model with a batches ceiling in the output limits table, such as Claude Opus 5.5. Claude Opus 5.6 and Claude Sonnet 5.6 fail above 128,000 output tokens even with the header.